**Browser calls to the Claude API that fail with 401**

A web page calls the Claude API directly with a valid credential and still gets a 401. Browsers attach an `Origin` header, and an organization or workspace setting can block direct browser requests. The sign of this case is an error message starting with `CORS requests are not allowed for this Organization`. The credential isn't at fault and editing the browser request won't help. The fix is to move the call to a back end that you run.